Seven places to run Claude share one Messages API capability in beta, for all models: the Claude API, Microsoft Foundry, Claude Platform on AWS, Amazon Bedrock, Amazon Bedrock (bedrock-runtime), Claude Models on Google Cloud (Anthropic managed), and Claude Models on Google Cloud (Google managed). On each of them an application can have stale tool results or thinking blocks from earlier turns cleared out of the conversation history. That shared capability is context editing, and its beta header is `context-management-2025-06-27`.